**Exact algorithm for the size Claude shrinks an image to? Python, please.**

Anthropic's reference helper returns the pre-padding size. Each 28x28 pixel patch costs one visual token. A size fits when both sides, rounded up to a multiple of 28, stay within `max_edge` and the patch count stays within `max_tokens`. Fitting images come back unchanged. For the rest, a binary search on the long edge finds the biggest fitting size with the same aspect ratio. Defaults are for standard-tier models; high-resolution-tier models use 2576 and 4784.

```python
import math


def count_image_tokens(width: int, height: int) -> int:
    return math.ceil(width / 28) * math.ceil(height / 28)


def resized_size(
    width: int,
    height: int,
    max_edge: int = 1568,
    max_tokens: int = 1568,
) -> tuple[int, int]:
    def fits(w: int, h: int) -> bool:
        return (
            math.ceil(w / 28) * 28 <= max_edge
            and math.ceil(h / 28) * 28 <= max_edge
            and count_image_tokens(w, h) <= max_tokens
        )

    if fits(width, height):
        return (width, height)
    if height > width:
        resized_h, resized_w = resized_size(height, width, max_edge, max_tokens)
        return (resized_w, resized_h)

    aspect_ratio = width / height
    lo, hi = 1, width
    while lo + 1 < hi:
        mid = (lo + hi) // 2
        if fits(mid, max(round(mid / aspect_ratio), 1)):
            lo = mid
        else:
            hi = mid
    return (lo, max(round(lo / aspect_ratio), 1))


print(resized_size(1075, 1520))  # (924, 1307)
```

Pillow applies it with `image.resize(resized_size(*image.size))`.